**Claude Haiku 5.5: how much can go in, how much comes out, and can it read pictures?**

*Limits for Haiku 5.5, please. I also have screenshots to send.*

The context window of Claude Haiku 5.5, meaning the amount of content it can work with in a request, is 1M tokens. On the synchronous Messages API, a response can run to at most 128K tokens. That output ceiling applies specifically to synchronous calls.

Your screenshots are fine. The model accepts both text and images as input. What it returns is text only, so it can describe or extract information from a screenshot, but it does not produce images.